**`user_ids[]` after leaving the legacy Claude Enterprise reports**

`user_ids[]` narrows the legacy Claude Enterprise usage and cost reports to particular users. It is one of the few filter names that changes in the beta Usage and Cost Analytics API, where the equivalent is `actor_ids[]`. The values stay put: the newer filter takes the same tagged IDs that begin with `user_`. Migration therefore means renaming the parameter and passing the existing list unchanged.